# Reading the message on a Compliance API 404

Every 404 in the table below carries the type `not_found_error`, so the message text is what separates the cases in Anthropic's Compliance API. Messages might be reworded over time, while status codes and type values are part of the API contract.

| Message | Where it appears | What it indicates |
| --- | --- | --- |
| `Not found` | List endpoints such as `GET /v1/compliance/activities` as well as single-resource paths | The request had no accepted credential, or the path does not exist. The two responses are identical, and no resource ID is involved. |
| `Not found` | Transparency log endpoints, with a valid key | Possibly no log that this key can read. |
| `Chat conversation not found: 'claude_chat_...'` | A chat ID in the path | Hard-deleted by an earlier Compliance API call, removed by the organization's retention policy, or in an organization the key cannot read. |
| `Generated file not found` | Generated-file metadata endpoint | No readable tool-generated file matches. |
| `Generated file content not found` or `File content not found` | Generated-file content endpoint | The same problem, reported by the content endpoint. |
| `File not found` or `Chat conversation not found` | Either generated-file endpoint | Further wordings these endpoints can return. |
| `Artifact version not found` | Either artifact endpoint | No readable artifact version matches. |

For the chat row, compare the ID with a recent `claude_chat_created` or `claude_chat_viewed` activity in the Activity Feed. A recent activity combined with a read that still fails means that the chat was hard-deleted, through the API or by retention expiry, or lies outside the key's scope.

The last four rows share one fix despite their different wording, and it starts by looking up the chat that the ID came from. The Security posture endpoint is a separate case: its bare `Not found` does not signal a failed authentication.